**Practice problems: naming the state of work in Claude Managed Agents async tools**

With async tools (beta), an agent writes short scripts that call its tools, and Anthropic's servers run them. For each situation, decide which of the terms *waits on you*, *open* and *stop* apply.

**Problem 1.** A call to a payment tool needs a confirmation from your application, which hasn't sent one.
*Answer:* The call waits on you, the term for a call that needs a confirmation or a result from your application. It has no result yet, so it is also open.

**Problem 2.** In a self-hosted sandbox, a call needs its result from your worker.
*Answer:* This call waits on you as well. In a self-hosted sandbox, the term covers what your worker has to supply.

**Problem 3.** A call needs nothing from your application or worker but is still running.
*Answer:* It is open, because a call is open until it has a result. It doesn't wait on you.

**Problem 4.** A script's code has completed. Two of its three calls have results.
*Answer:* The script is open. Unless the server ends it, it stays open until its code has completed and none of its calls is open.

**Problem 5.** The server ends a script.
*Answer:* The script is no longer open.

**Problem 6.** The budget halts the agent while a script has a call running.
*Answer:* This is a stop, which halts the agent and usually leaves its scripts open. A refusal causes a stop too, and so do many errors.